A config file for a tutoring marketplace's lesson-recap service has a single `client-id` entry, reused twice in the request its Azure Kubernetes Service (AKS) pod sends to Microsoft Entra. For Workload Identity Federation with the Claude API, that request needs two different client IDs, much as a parcel carries a sender and a recipient.

```python
data = {
    "client_id": os.environ["AZURE_CLIENT_ID"],  # the caller
    "scope": "api://<APP_ID>/.default",          # the audience
    # grant_type and the client_assertion fields follow
}
```

In this Python excerpt, `client_id` identifies the caller. Its value is the managed identity's client ID, which the `azure-workload-identity` webhook injects into the pod as `AZURE_CLIENT_ID`. The `scope` tells Entra whom to address the token to: `<APP_ID>` is the client ID of the app registration that represents the Claude API audience. Neither value may stand in for the other, so the config keeps only `<APP_ID>` and reads the caller's ID from the environment.